**Q: A colleague changes the question timeout from `/config` in Claude Code, but I can't find that row. Why? Can I put it in the project settings instead?**

The row is labeled **Question auto-continue timeout**, and Claude Code hides it while managed settings or the `--settings` flag set the underlying key, `askUserQuestionTimeout`. Check whether your organization's managed settings define it, or whether you started the session with `--settings` supplying it.

That key lets an unanswered `AskUserQuestion` dialog continue by itself after idle time. When the row is visible, changing it in `/config` writes the value to your user settings, `~/.claude/settings.json`. As for the project file, the key's scope is user or managed, which doesn't include the project's `.claude/settings.json` or the local `.claude/settings.local.json`.